The Access and Use Requirements in the Official MCP Registry Terms of Service set conditions for anyone using the Model Context Protocol (MCP) Registry, currently in preview. The user must be at least 18 years old, must not be barred from the Registry under applicable law, and must log in through a method approved by the Registry maintainers, which may involve third-party applications or software. Use has to comply with applicable law, regulation and third-party rights, including rules on import or export of data or software, privacy and intellectual property. Encouraging or promoting illegal activity, or the violation of third-party rights or terms of service, is forbidden.